`id`, `name`, `description` and `metadata` are read-only attributes of each environment returned by `anthropic_beta_environments`, a data source in the Anthropic Terraform provider. The `id` is the environment identifier, for example `env_...`. The `name` is human-readable. The `description` is a user-provided string and is null when unset. The `metadata` attribute is a Map of String that holds user-provided key-value pairs.